# Reference card: `POST /v1/user_profiles/{id}/action_urls`

**Purpose.** This Claude API endpoint creates an enrollment link. An end customer uses the link to connect their user profile (the record whose ID you send on requests made for them) to their own Anthropic organization in the Verification Portal.

**Precondition.** The user profile has to exist already.

**Request.** Put the profile's ID in the path, and set `action.type` to `enroll_end_user` in the body:

```json
{
  "action": { "type": "enroll_end_user" }
}
```

**Response.**

```json
{
  "type": "user_profile_action_url",
  "url": "https://portal.anthropic.com/enroll?enrollment_token=...",
  "expires_at": "2026-03-15T11:00:00Z"
}
```

| Field | How to use it |
|---|---|
| `type` | The value is `user_profile_action_url`. |
| `url` | Pass it along unchanged. Never parse it or assemble one yourself, since the format can change. |
| `expires_at` | The link stops working at this time, about an hour after creation. |

**Timing.** The short lifetime means that the call belongs at the moment the customer asks for the link, for instance on a button click in your product. A link created in advance and placed in an email may be read after it has expired.

**The `404` response.** Two situations share this status: the API can't find the user profile ID, or creating enrollment links isn't enabled for your organization. Verify the ID first.

**Platform availability.** Microsoft Foundry doesn't offer this endpoint. With a Microsoft Foundry deployment hosted on Anthropic, create the link from the Claude API organization that created the user profile. Claude Platform on AWS uses a different endpoint, `POST /v1/user_profiles/{id}/enrollment_url`, with the `anthropic-beta: user-profiles-2026-08-18` header.